Six items make up the input when a tool result is returned to Claude Haiku 4.5 with thinking on: tools, the user message, thinking, a text response, the tool use and the tool result. One turn later there are seven: tools, the first user message, the first text response, the tool use, the tool result, the second text response and the new user message. Thinking has left the list. That pattern on the Claude API belongs to models that strip previous thinking blocks, a group covering Haiku models through 4.5, Opus models before 4.5 and Sonnet models before 4.6.